# Choosing how to launch Claude from outside the app

Several Anthropic products can be started from a link or a script, and each one opens something different. Pick by where the session should appear.

**A terminal session on the machine where the link is clicked.** Use a Claude Code deep link, a URL that starts with `claude-cli://open`. It opens Claude Code in a new terminal window, optionally in a chosen directory and with a prompt pre-filled from the `q` parameter. The prompt is not sent until the person presses Enter.

**A Claude Desktop session on a remote machine over SSH.** Claude Desktop handles its own `claude://` links, which are separate from the `claude-cli://` scheme of Claude Code. Shareable links for Claude Desktop can open a session on an SSH connection.

**A new session on a phone.** The Claude app on iOS and Android can be opened on its new-session page from a link.

**Output captured by a script, with no terminal window.** Use the non-interactive mode of Claude Code. It runs Claude from a script and lets the script collect the output. A `claude-cli://` link is the wrong tool here, because it opens a terminal window and waits for a person to send the prompt.

**A terminal session with a long, prepared prompt.** Keep the deep link but move the text out of the URL. Store the runbook prompt in the repository as a Claude Code skill, invoked as a `/skill`, and let the link's `q` parameter only name that skill.

| Need | Use |
| - | - |
| Local terminal session | `claude-cli://` deep link |
| Desktop session over SSH | Claude Desktop link |
| New-session page on iOS or Android | Claude mobile app link |
| Scripted run with captured output | Claude Code non-interactive mode |